**The area above my Claude Code prompt where mods draw now just says `▸ plugin panel hidden`, and the buttons' shortcuts are dead. Did I uninstall something by accident?**

No, the band (that area above the prompt) is only collapsed. It collapses when you press Ctrl+X then Ctrl+A, or whatever keys you bound in their place, and in fullscreen rendering also when you click the `[-]` on its first row. It remains that way until you expand it or start Claude Code again, and during that time no hotkey or `action` binding presses a button in it. To bring it back, press the keys the row names, Ctrl+X then Ctrl+A by default. In fullscreen rendering, clicking the row works too.